Fast mode is a Claude Platform feature that provides faster output from Claude Opus 5.5, the legacy Opus model whose Claude API ID is `claude-opus-5-5`. The added speed is billed at premium pricing. For reference, the base price of Claude Opus 5.5 is $4 per million input tokens and $20 per million output tokens.